Finding out which pre-built Skills Anthropic maintains for the Claude API, along with each one's `id`, `display_title`, `latest_version` and `created_at`, starts with a client that sends the header `anthropic-beta: skills-2025-10-02`, since the Skills API is in beta and requires it. Skills are packaged instructions, code and resources for specific tasks. The Claude Cookbook's October 14, 2025 tutorial builds such a client with the Anthropic Python SDK and reads `data` from `client.beta.skills.list(source="anthropic")`.

```python
from anthropic import Anthropic

client_with_skills_beta = Anthropic(
    api_key=API_KEY,
    default_headers={"anthropic-beta": "skills-2025-10-02"},
)
skills_response = client_with_skills_beta.beta.skills.list(source="anthropic")
print(f"Found {len(skills_response.data)} Anthropic-managed skills")
```